**In what order do stream events arrive for a progress update?**

A progress update (beta) is the note that a supported model such as Claude Opus 5.5 writes before a tool call. Its `thinking` block opens with empty `thinking` and `signature` fields. Text comes through `thinking_delta` events, and a `signature_delta` follows before the tool call's block opens.

```sse
data: {"type":"content_block_start","index":1,"content_block":{"type":"thinking","thinking":"","signature":""}}

data: {"type":"content_block_delta","index":1,"delta":{"type":"thinking_delta","thinking":"Tokens in auth.py last an hour. Checking whether session.py refreshes them."}}

data: {"type":"content_block_delta","index":1,"delta":{"type":"signature_delta","signature":"Es8CCkYICxIM..."}}
```

With `display: "updates"` and the `thinking-display-updates-2026-08-18` beta, treat the block as an update as soon as one delta has text. Waiting several seconds before an update is normal.